`--max-idle` on the `ant` CLI worker and `max_idle` on the SDK class `EnvironmentWorker` (TypeScript: `maxIdleMs`; Go: `MaxIdle`) change the idle limit of a self-hosted Claude Managed Agents worker (beta). The idle limit is how long a session can stay idle before the worker finishes with it, and the default is 60 seconds. Workers started by the `cma-sandboxes` Helm chart differ: they begin with a limit of 30 minutes, which you adjust through the chart's `sandbox.idleTimeout` setting.